A plugin for Claude is allowed to connect to a Connector that its developer does not own, provided that Connector is approved in Anthropic's Software Directory. That allowance is the exception to a general rule. For other listed software, such as an MCP server, the developer has to verify ownership or control of each API endpoint, domain, and user interface it connects to, and of external resources it retrieves or renders. Both the rule and the plugin exception appear in the Anthropic Software Directory Policy.